`predefined_agents` is a list under `workflows`, the setting in an agent's `multiagent` block in Claude Managed Agents (beta). Predefined agents that you name in it can take part in workflow runs, which execute programs the agent writes to run many agents. Java and PHP call the list `predefinedAgents`, while C# and Go use `PredefinedAgents` under `Workflows` in `Multiagent`. A run is not limited to that list, because the program can also define inline agents itself.